Omar, a contract developer, dislikes audit reports that say "improve contrast" without naming colors or elements. He wants detail he can act on. The output template of the accessibility-review skill, in the Design plugin of Anthropic's knowledge-work-plugins repository, adds three element-level tables to its WCAG 2.1 AA audit report. Their header rows are:

```markdown
| Element | Foreground | Background | Ratio | Required | Pass? |
| Element | Tab Order | Enter/Space | Escape | Arrow Keys |
| Element | Announced As | Issue |
```

The first is the Color Contrast Check, which compares the ratio with the required one and marks a pass or fail. The second is Keyboard Navigation, which records tab order and what each key does. The third is Screen Reader, which records how each element is announced and any problem. The report closes with Priority Fixes, a ranked list running from critical through major to minor, which tells Omar where to begin.